**Q: I already have a memory store on Amazon Bedrock that wasn't created through Terraform. How do I bring it under the Anthropic provider?**

The `anthropic_beta_bedrock_memory_store` resource supports import through the `terraform import` command. Pass the resource address, made of the resource type and your label, followed by the memory store's ID:

```shell
terraform import anthropic_beta_bedrock_memory_store.example_beta_bedrock_memory_store '<memory_store_id>'
```

Swap `example_beta_bedrock_memory_store` for the label that you use in your configuration, and replace `<memory_store_id>` with the store's unique ID, which has the form `memstore_...`. The provider's source address is `anthropics/anthropic`, and it is in public beta.